**Bare minimum for a Claude ticket classification prompt: what goes in, what comes out?**

Going in is the text of the support request itself. Coming out are two items that the prompt asks Claude for: a one-sentence summary of the request, and its intent, meaning the category label that best describes what the customer wants.

Suppose the prompt contains this ticket:

```
<request>My parcel was due Tuesday. Where is it?</request>
```

With `Order Tracking` among the valid intents, a well-formed reply would look like this:

```
<summary>The user wants to know where their late parcel is.</summary>
<intent>Order Tracking</intent>
```

Anthropic's example routing prompt builds on that core with a role for Claude, a list of valid intents, formatting instructions, and sample tickets.